# Questions administrators ask about helper scripts for Claude Code in the terminal

These answers concern organizations that manage Claude Code in the terminal from the Enterprise Admin Console, where a **Helper script** is set on the **Connection** page and an **OTLP headers helper script** on the **Telemetry & updates** page.

**Where does a script go on Windows?**
Under `C:\Program Files`, for example `C:\Program Files\Corp\cred-helper.exe`. Every file that an argument names belongs under that folder as well, and each file needs its full path.

**Is `C:\Program Files (x86)` acceptable?**
No. Install under `C:\Program Files` only.

**Does Claude Code verify file permissions on Windows?**
It checks only the location of the files. For that reason, keep the default permissions of `C:\Program Files`.

**Some laptops have `AWS_PROFILE` in their Claude Code managed settings. Does that matter?**
Yes. On any computer whose Claude Code managed settings set a credential for the organization's cloud provider, the **Helper script** doesn't run. `AWS_PROFILE` is one example of such a credential setting.

**Is telemetry held back when the OTLP headers helper script can't run?**
It is still sent. The only thing missing is the set of headers from that script.

**How can a developer find out why a script was skipped?**
The `/status` command in Claude Code gives the reason. It serves both scripts, so the same command explains a **Helper script** that didn't run and an **OTLP headers helper script** that didn't run.